Claude Code transcripts in Claude Desktop received several additions in v1.11187.4 (2026-06-05). Math began to render for both inline and block expressions. A triple-click selected a whole code block, and the right-click menu gained actions to copy a code block or a piece of inline code. The Claude Code sidebar changed too, with drag-to-reorder and A→Z sorting for projects.